**The text of a progress update**

A progress update, in beta on the Claude API, is a `thinking` block that a supported model such as `claude-opus-5-6` writes before a tool call. The text returned in the block is a summary of the model's note, normally a sentence or two long. Code shouldn't depend on that length. When the application sends the block back to the API, Claude gets the full note.